**Shipping a new Plugin version from the command line**

To add a version to a Plugin in a `manual` marketplace, an admin needs the Plugin's ID, the version's files (including the manifest `.claude-plugin/plugin.json`), and an Admin API key scoped to `write:plugins`. The files go in parts named `files[]`; a part named plain `files` is not read.

```bash
curl https://api.anthropic.com/v1/organizations/plugins/$PLUGIN_ID/versions \
    -H 'Content-Type: multipart/form-data' \
    -H 'anthropic-version: 2026-10-21' \
    -H "Authorization: Bearer $ANTHROPIC_API_KEY" \
    -F 'files[]=@/path/to/file'
```

This request is Create Plugin Version in the Plugins API, a Claude Enterprise-only API that Claude Platform (Claude Console) organizations and organizations with HIPAA readiness enabled cannot reach.